An event-planning product lets organizers state success criteria, such as "three venues under budget," at any moment. Sometimes nothing happens for minutes, and sometimes the request fails with a 400.

The product runs on Claude Managed Agents (beta, header `managed-agents-2026-04-01`) with async tools and sends the criteria as a `user.define_outcome` event. What happens depends on the session's state:

- While the session is `running`, the event waits until the turn ends.
- At `requires_action`, the event is rejected with a 400 error.

The developer should check the state before sending, and hold the organizer's criteria in the app while the session is at `requires_action`. The evaluation of the outcome follows similar timing: it also waits until the turn ends, so organizers shouldn't expect a verdict in the middle of a turn.